A propose-before-building prompt makes Claude Sonnet 5 pause on a design brief and present choices first. Doing so breaks the model's default visual style and gives the user control of the direction. One version reads:

```text
Before building, propose 4 distinct visual directions tailored to this brief (each as: bg hex / accent hex / typeface, plus a one-line rationale). Ask the user to pick one, then implement only that direction.
```

Each of the four proposals names a background color, an accent color, and a typeface, with one line of reasoning. Only the chosen direction is implemented.